**Q: Porting our Claude cost collector from the Python SDK to a hand-rolled HTTP client. Was the SDK adding anything behind the scenes that I now have to add myself?**

Two headers, on top of your credential. Anthropic's Usage and Cost Analytics API is in beta, and each request to it has to carry the beta header along with an `anthropic-version` header. The beta header reads exactly:

```text
anthropic-beta: analytics-usage-cost-2026-08-24
```

Both the SDK and the `ant` CLI attach the pair without any configuration, which is why your old code never mentioned them. In your own client, set them on every call to `/v1/organizations/analytics/usage` and `/v1/organizations/analytics/cost`, not just the first one. The SDK was also fetching later result pages for you as you read rows, so your client takes over that job.